**Q: What's inside `group` on an `anthropic_rate_limits` item? I can't tell which API each nested name refers to.**

In the Anthropic Terraform provider, `items.group` describes the rate-limit group that an entry's limits apply to, and it has one nested attribute for each group type. All six are read-only, and each carries an `id` that identifies the group.

The `batch` attribute stands for the Message Batches API, and `files` stands for the Files API. A family of models appears as `model_group`. The Skills API is `skills`, the Token Count API is `token_count`, and `web_search` is the Messages API web search tool. These six names are also the values that the data source's `group_type` filter accepts.